After adding precision, recall and specificity to the eval for a Claude-powered forum spam filter, a developer opens the report and finds dashes in every metric column. The runner still writes `"grade": true` for each post.

The report adapter used with `/claude-api build-eval` reads per-case scores from `grade` in `results.jsonl` and nowhere else. A bare bool or number cannot be matched to several declared metrics, which produces the dashes.

When an eval tracks more than one quality metric, `grade` must be a dict keyed by metric id:

```json
{"grade": {"precision": 1.0, "recall": 1.0, "specificity": 0.0}}
```

The ids are those declared under `metrics` in `.claude/hillclimb/<flow>/_state.json`. The runner populates every id on every case's `grade`, so each forum post carries all three values.